**Recovery steps after a 5xx on a Linked billing scope change (Claude Platform, beta)**

A 5xx response to the code exchange for a change of scopes can leave the customer without their earlier connection to your user profile, and requests billed to their Claude organization are refused until an exchange succeeds. Recover in this order:

1. Send the customer to approve again, asking for the new scopes.
2. Should the exchange from that approval return `invalid_grant`, unlink the customer and have them link again.